During an audit, an entry under **Certificates** for a Claude Enterprise MCP tunnel matches nothing anyone recognizes. It could be an old certificate authority (CA) that an install is still serving, and that possibility gets checked first. Should no explanation emerge, the tunnel needs the compromised-tunnel response too, and an Owner's revocation of the CA doesn't remove that need. The initial check is part of "Revoke an unused certificate," followed together with an Owner.